**Why a background agent seems stalled**

A background agent in Claude Code may be waiting for a usage limit, or it may have been retrying for a minute. As of January 5, 2027, both states are spelled out, together with when the next attempt happens. Claude Code 2.1.359 added this status information to the agent panel.